A drone-survey company writes its backend in Go and wants Claude to query flight-log tools on a remote server. While filling in the beta flag, the engineer's editor suggests two similar constants with different dates, one ending in `2025_04_04` and one ending in `2025_11_20`.

The later date is the right choice. The feature is the MCP connector, a beta of the Claude Messages API in which Anthropic connects to a remote MCP server on the server side. It requires the flag `mcp-client-2025-11-20`, and the Go SDK provides it as the typed constant `anthropic.AnthropicBetaMCPClient2025_11_20`. The older `...2025_04_04` constant is deprecated.

Beyond the constant, the request must define the server in `mcp_servers` and reference it from an `mcp_toolset` entry in `tools`, with `mcp_server_name` matching the server's `name`.